**Goods and Money: Comparing Two Sides of Bling MCP**

Bling MCP, a Claude marketplace plugin for accessing and managing a Bling ERP account in Claude, covers both the goods that a business sells and the money that moves through it. The table sets the two sides next to each other.

| | Goods | Money |
|---|---|---|
| Capability | Inventory management | Financial health |
| What the user sees | Real-time stock balances across warehouses; items near stockout | Daily revenue summaries; accounts receivable and payable; cash flow |
| Tools include | `getStockBalance`, `createStock` | `createAccountPayable`, `createAccountReceivable`, `listAccountPayables`, `getAccountReceivableBoletos`, `getBordero` |

The goods side reaches beyond stock counts, because the plugin also has tools for the products themselves. These include `createProduct` and `getProduct`, together with `createProductCategory`, `createProductGroup` and `createProductSupplier`.

On the money side, the tool names reflect both directions of payment. Accounts payable, the amounts a business owes, appear in `createAccountPayable` and `listAccountPayables`. Accounts receivable, the amounts owed to the business, appear in `createAccountReceivable` and `getAccountReceivableBoletos`.

Alongside individual tools, Bling MCP ships with pre-built business skills, which are ready-to-use workflows. Stockout Radar echoes the inventory concern in its name, and Financial Health diagnostics shares its name with the financial capability. A third skill in the set is called Daily Retail Cockpit.